Dmitri, a freelancer adding video meetings to a real-estate agency's site, had the browser code written but could not join anything: his page asked a server for a signature, and no such server existed yet. He also wanted to look at the SDK's own files.

A missing backend signature endpoint is one of the common failure points named in the Zoom Meeting SDK Web skill, part of the partner-built Zoom plugin in Anthropic's knowledge-work-plugins repository. In the skill's flow, the page fetches a Meeting SDK signature from a backend and passes it when joining. According to the skill, the GitHub repository `zoom/meetingsdk-auth-endpoint-sample` is a backend for generating those signatures, so Dmitri can start there. For his second wish, the skill lists `zoom/meetingsdk-web`, which holds the SDK source together with `helper.html`.